**Where to manage a Claude subscription depends on where it was bought**

Someone who wants a receipt or a new payment method for a Claude Pro, Max, or Ultra plan should first recall where the plan was purchased. A purchase made on the web is managed in Claude under Settings > Billing. If the person subscribed inside the mobile app, the payment runs through an app store, and receipts and payment methods live in the app store account. That means the Apple App Store for Claude for iOS and Google Play for Claude for Android.